**I assumed Claude produces the embeddings in the Cookbook's LlamaIndex sub-question example, since it's the model in use. Is that right?**

No. In the Claude Cookbook SubQuestionQueryEngine recipe (March 1, 2024), Claude Opus 5.5 serves as the LLM, while a separate Hugging Face model, `BAAI/bge-base-en-v1.5`, is the embedding model. The Python setup looks like this:

```python
from llama_index.embeddings.huggingface import HuggingFaceEmbedding

embed_model = HuggingFaceEmbedding(model_name="BAAI/bge-base-en-v1.5")
```

Note that the argument is `model_name`. The recipe installs `llama-index-embeddings-huggingface` for this step and registers the result with `Settings.embed_model = embed_model`, using `Settings` from `llama_index.core`.